**Q: How do I hook up GitHub so Claude Code reports the PRs it helped with?**

That feature is contribution metrics, in public beta on Claude for Teams and Claude for Enterprise plans. Setup involves two roles:

1. A GitHub admin installs the Claude GitHub app on your organization's GitHub account from github.com/apps/claude.
2. An Owner opens claude.ai/admin-settings/claude-code and enables the Claude Code analytics feature.
3. On that same page, the Owner turns on the "GitHub analytics" toggle.
4. The Owner completes GitHub authentication and selects which GitHub organizations to include.

Only repositories hosted on github.com are covered. Organizations with Zero Data Retention enabled or customer-managed encryption keys can't get contribution metrics and see usage metrics only.